Marcus administers tooling for a robotics startup. He created a separate LLM gateway key for every engineer, and now he is hand-editing one configuration file per laptop to get each key to its owner. He would rather ship a single identical file.

Claude Code's `apiKeyHelper` setting makes that possible. It names a command that Claude Code runs to fetch the key, and Marcus distributes that one command in the managed settings file:

```json
{
  "env": {
    "ANTHROPIC_BASE_URL": "https://llm-gateway.example.com"
  },
  "apiKeyHelper": "/usr/local/bin/get-gateway-key"
}
```

Because the command authenticates to the company's secrets store as the local developer, every machine ends up with its own key from the same file.

There is also a manual route. Marcus can hand each engineer a key through the company's existing secrets process and have them set `ANTHROPIC_AUTH_TOKEN` on their own.